**Q: I've seen an `X-Atlassian-Token` header in Jira upload examples. I take it that it's mandatory when attaching a file?**

Yes. The jira-api skill in Anthropic's claude-tag-plugins repository states that `X-Atlassian-Token: no-check` is required for attachment uploads, because it disables the XSRF check. In the Jira Cloud REST API, the upload is `POST /rest/api/3/issue/{keyOrId}/attachments`, sent as `multipart/form-data` with the field name `file`.

```
curl -F "file=@-;filename=screenshot.png;type=image/png" -H "X-Atlassian-Token: no-check" URL < path.png
```

Here `URL` is the attachments endpoint for your issue. The command reads the file from stdin, gives it a plain name that you typed, and declares its type.